**Glossary: the vocabulary of a Claude Models API record**

**Models API.** The part of the Claude API that reports metadata about Claude models. The Python and TypeScript SDKs expose it through the same two methods: `client.models.retrieve("<model-id>")` for one model and `client.models.list()` for all of them.

**Model object.** The record that describes one model. It carries `id`, `display_name`, `max_input_tokens`, `max_tokens` and `capabilities`. The Python SDK presents these as attributes, and the raw JSON response uses the same names as keys.

**`id` and `display_name`.** The first is the exact identifier, such as `claude-opus-4-8`. The second is the readable label, such as "Claude Opus 4.8".

**`max_input_tokens`.** An integer giving the model's context window. When someone asks how large a model's context is, this is the field to read.

**`max_tokens`.** An integer giving the maximum number of output tokens. The shorter name can look like the general limit, but it is not the context window.

**`capabilities`.** A nested structure with entries that include `image_input`, `structured_outputs`, `thinking`, `effort` and `context_management`. In the Python SDK the whole object can be `None`.

**`supported`.** The flag at the leaf of a capability path. It holds the yes/no answer for that feature.

**`image_input`.** The entry that reports vision support. A developer looking for vision follows this name:

```python
m = client.models.retrieve("claude-opus-4-8")  # client: a Python SDK client

print(m.display_name, m.max_input_tokens, m.max_tokens)
if m.capabilities is not None:
    print("vision:", m.capabilities.image_input.supported)
```

The `None` check comes first because the path to `image_input` starts at `capabilities`.